Each assume-role call against the IAM roles of an Enterprise Frontier Safeguards (EFS) storage stack must present an external ID, and that external ID is built from the Anthropic organization ID. A customer who supplies an AWS Organizations ID instead, or any other different value, ends up with roles that Anthropic cannot assume. The CloudFormation parameter that carries the value is `OrganizationId`.